Whether an interceptor sees the retry on a fallback model comes down to where it was registered on the Anthropic SDK client. Those placed earlier in the order are skipped by that second send, and those placed later process it. The dividing point is the refusal-fallback middleware, the opt-in built-in that automatically resends a beta Messages request after Claude declines it (`stop_reason: "refusal"`). Request annotation, timing or logging that must also apply to the fallback model's request therefore belongs after the refusal-fallback middleware in the registration order.